**Q: How do I switch the layout of an embedded Zoom meeting from code?**

Call `client.changeView()` with the name of the view you want. According to the Embed Meetings guide in the Zoom plugin, which sits in the partner-built folder of Anthropic's knowledge-work-plugins repository, the method accepts three values: 'speaker', 'gallery' or 'ribbon'. The guide presents it in its example of customizing the meeting UI with the Zoom Meeting SDK, as the way to change the view programmatically. Its sample switches to gallery:

```javascript
client.changeView('gallery');  // 'speaker' | 'gallery' | 'ribbon'
```

The `client` in the guide's code is created with `ZoomMtgEmbedded.createClient()` for Component View, the web mode that embeds the meeting in a specific DOM element.